Mateo supervises a construction site and wants his Google Drive listing arranged by folder status first, then with the most recently edited files on top, and finally by name.

Sorting in the Google Drive API v3 is set by the `orderBy` param on `GET /files`. The reference in the google-drive-api skill, part of the google-drive plugin in anthropics/claude-tag-plugins, lists the accepted keys: `createdTime`, `folder`, `modifiedByMeTime`, `modifiedTime`, `name`, `name_natural`, `quotaBytesUsed`, `recency`, `sharedWithMeTime`, `starred` and `viewedByMeTime`. Appending ` desc`, with its leading space, sorts a key in descending order, and commas separate multiple keys. Mateo's arrangement is the value:

```
folder,modifiedTime desc,name
```

Here ` desc` is attached to `modifiedTime`, so the latest edits come first on that key. A different day's question, such as which files use the most quota, could be sorted with `quotaBytesUsed desc`.